A training specialist at a manufacturing company on a Claude Enterprise plan owns an onboarding deck on claude.ai/design. Colleagues in another department have moved their projects to Claude, but he can't move his, and his company assigns custom roles.

His role is worth checking. A project moved from standalone Claude Design becomes an artifact in Claude, so on Team and Enterprise plans, artifacts need to be on for the organization. On Enterprise plans with custom roles, the person's role needs artifacts too.

He should ask an owner to check that artifacts are turned on for the organization and included in his role. Then he opens the project at claude.ai/design, starts the review from the pop-up or banner, and confirms the move. His project keeps working in the standalone version until it closes on December 14, 2026.